A shipping company's operations director sends Priya, the Claude Enterprise administrator, a request: turn on a certain connector for everyone except contractors. A week later someone asks for a different cap for just three analysts. Priya goes looking for a way to set exceptions person by person.

In Claude Enterprise, nearly every control is configured for a group, a named set of members, rather than for individuals. That holds for surfaces, connectors, governance and caps. A handful of settings are organization-wide ceilings instead. When an administrator wants to scope a control to a specific subset, such as "just these three members" or "everyone except contractors", the organization likely needs another group. Priya therefore gives contractors a group separate from employees, adds a small group for the three analysts, and attaches each control to the group it concerns.